**After finishing a task with an agent, which parts of the chat belong in the skill?**

Four things deserve attention when you extract an Agent Skill from a hands-on session:

- **The steps that worked:** the sequence of actions that ended in success.
- **Your corrections:** each place you redirected the agent's approach, for instance "use library X instead of Y" or "check for edge case Z."
- **Input and output formats:** what the data looked like when it went in and when it came out.
- **The context you supplied:** facts, conventions or constraints specific to your project that the agent didn't already know.

Read the conversation with those four in mind, and build the skill's `SKILL.md` instructions from what you find.